**Does your model work with a capped agent session?**

Check the model ID against these families:

- Opus: `claude-opus-5-6`, `claude-opus-5-5`, `claude-opus-5`, `claude-opus-4-8`, `claude-opus-4-7`, `claude-opus-4-6`, `claude-opus-4-5-20251101`
- Sonnet: `claude-sonnet-5-6`, `claude-sonnet-5-5`, `claude-sonnet-5`, `claude-sonnet-4-6`
- Haiku: `claude-haiku-5-5`, `claude-haiku-4-5-20251001`
- Fable: `claude-fable-5-2`, `claude-fable-5-1`, `claude-fable-5`
- Mythos: `claude-mythos-5-2`, `claude-mythos-5-1`, `claude-mythos-5`, `claude-mythos-preview`

Each one is supported by session budgets, the Claude Managed Agents spend caps. The feature is in beta, and its header is `managed-agents-2026-04-01`.